An identity engineer at an agency already keeps staff organized in groups, such as developers and analysts. His manager wants different groups to have different AI limits and asks whether the groups can drive those limits.

In Claude for Government, administrators can use SCIM group mappings to set controls for specific seat tiers. SCIM is a standard for provisioning users and groups, and a seat tier is a class of seat with its own spend and model limits, which program offices can define themselves. Three controls can be set through the mappings: rate limits, dollar caps and allowed models. He could therefore give the developers' tier one dollar cap and set of allowed models and give the analysts' tier another. Anthropic described this capability on July 7, 2026, when Claude Code and Claude Cowork entered public beta in Claude for Government Desktop.